To put a tool's complete definition inside a system message partway through a conversation, a developer on the Claude API uses a feature that is in beta as of its September 22, 2026 announcement. The definition goes in a `tool_addition` block, and the prompt cache is preserved. The header that goes with this beta is `inline-tools-2026-09-15`.